Marisol runs IT for a small network of outpatient clinics. Her staff want to start using the clinics' Claude Enterprise organization, and she wonders whether she can prepare it for healthcare compliance herself or must hand the job to someone else.

She can do it herself if she is an eligible admin. Anthropic announced in a Claude changelog entry that HIPAA configuration is now self-serve: an eligible admin can get a Claude organization ready for HIPAA on their own. This applies to Claude Enterprise and to the Claude Platform (API).

The work happens in one flow. Marisol reviews and accepts the Business Associate Agreement (BAA), downloads the implementation guide, and enables the HIPAA configuration. Two cautions apply before she starts. The configuration can't be turned off once enabled, and not every feature is covered, so she should check the lists in the Help Center and the API docs.